**Setting up agents on Claude Platform on AWS today, and we'll put them on a schedule next quarter. Anything I can't retrofit later?**

The IAM role cannot be added afterward. On Claude Platform on AWS, a Managed Agents scheduled deployment (beta) needs an agent that has `execution_identity`, and creating a deployment for an agent without that field returns a 400 error. The role can be set only when the agent is created, and the Claude Console cannot set it.

Give `execution_identity` this value at creation time, with your own role's ARN:

```json
{"type": "aws_role", "role_arn": "arn:aws:iam::123456789012:role/example-role"}
```

For any agent that already exists without a role, the fix is to create another agent with one and build the deployment on that new agent.